An engineer building a podcast transcription assistant wants a preflight check. Before handing Claude a transcript that finished in the background, she would like to know whether the conversation stored on the server will take it.

Her conversations are message threads, a beta of the Messages API enabled by the `message-threads-2026-08-12` header. The transcript is a late result, the outcome of an async tool call sent on a later request. Some threads don't accept late results at all, and only one signal reveals this: the continue request returns a 404 with `error.details.error_code: "thread_not_found"`. The error doesn't say why, and there is no API to list or read a thread beforehand.

Her code should send the result and be ready for the error. If the 404 arrives, it resends the whole conversation from its own copy, transcript included, with `"thread": {"type": "create"}`.